**The Minimize button on Code panes**

The Minimize button arrived on the Terminal, Browser and iOS Simulator panes in Code with Claude Desktop v4.23118.0 (2026-11-05). A minimized pane remained as a small live view in a corner of the chat, or in the session rail when the rail was shown. It could be expanded again or closed, and in a corner it could also be moved and resized. At that release it was not yet available in third-party deployments.